**429 Too Many Requests leaves the cursor where it was**

429 Too Many Requests from the Claude Compliance API returns no data, so it gives no reason to move forward in a paginated read. The pagination cursor saved from the last successful page is still correct. Keep that cursor, wait the number of seconds in the `retry-after` header, and send the request again; do not advance the cursor on the failed response.